**Q: If I edit my task file from the command line while the productivity plugin's board is open, the board should pick up the change, right? And do I have to save when I move things around?**

Yes to the first, and no manual save is needed for the second. The task board in the visual dashboard (`dashboard.html`) of Anthropic's productivity plugin reads and writes the same `TASKS.md` file that you and Claude edit. It watches for external changes, so it syncs when the file is edited via the CLI. Changes made on the board are auto-saved. The board also supports drag-and-drop reordering, and that applies to whole sections as well as individual tasks.